**Retrospective: the prompt that won for the wrong reason**

This hypothetical retrospective follows a team comparing two system prompts for an invoice-extraction feature built on the Claude API. An automated grader (the function that turns each output into a score) ranked prompt B well ahead of prompt A.

*What the team found.* An engineer read twenty outputs that the grader had marked wrong, and five of them were correct answers. The working threshold is roughly one in ten: when more than that share of sampled failures look like grader errors, the grader needs fixing before any full pass. A grader that rejects good outputs this often makes the comparison partly a test of which variant happens to suit its blind spots, so B's lead said little about B's quality.

The engineer then graded a single saved output twice and got two different scores. That meant grader variance was stacked on top of model variance, and nobody had measured or reported it.

The longest outputs had also crashed the grader, and those rows had been logged as failures of the model. A grader has to survive the longest output a model might produce without truncating it, timing out or crashing, and a crash belongs in the results as `status: error`.

*What the team changed.*

- It repaired the grader and reread a sample of failures before paying for another full run.
- It began reporting grader variance with the results.
- It stopped counting crashed rows as model failures.
- It replaced the one blended score with `{correct, formatted, concise}`, using a separate judge call for each property. Separate metrics reproduce better, calibrate more easily and show which property an output missed.